Writing "HIPAA compliant" in marketing copy makes a contractual promise, so a reviewer should check that a business associate agreement (BAA) is available and that the product is actually configured for compliance. "Enterprise-grade security" likewise reads as a promise unless the copy spells out its meaning, such as whether SOC 2 is intended. Both judgments belong to Anthropic's marketing-claims-review skill, in the product-legal plugin of the claude-for-legal repository, which classifies the two phrases as specific factual claims needing substantiation.